**Questions and Answers: File-Based Memory in Claude Managed Agents**

**What form does a memory take?**
In Claude Managed Agents, the built-in memory feature stores memories as files, and the memory mounts directly onto a filesystem.

**Why did Anthropic choose a filesystem?**
Anthropic found that agents do best with memory when it builds on the tools they already use. A filesystem lets Claude apply the bash and code execution capabilities that already make it effective at agentic tasks.

**Did the approach change what models save?**
Anthropic reported that it did for its latest models at the time of the memory announcement, which it did not identify by version. With filesystem-based memory, those models were more discerning about what to remember for a given task, and the memories they saved were more comprehensive and well-organized.

**What does the file format give developers?**
Because memories are files, developers can export them and manage them independently through the API. They keep full control over what their agents retain.

**Can several agents use the same memories at once?**
Yes. Memories are held in stores, and multiple agents can work concurrently against one store without overwriting each other.